A ski resort's trail-map kiosk asks Claude to locate lift stations on a newly drawn map, and the call comes back refused as too large. The developer's instinct is to halve the picture and keep retrying until something passes.

Guessing isn't needed. The refusal happened because the image block carried `"transformations": {"oversized_image": "error"}`, which tells the Claude Messages API to reject an image it would otherwise resize. The 400 `invalid_request_error` states the image's dimensions and a target size. Two fixes work: scale the map to the reported target and resend, or change that image's `oversized_image` value to `"downsize"` and accept automatic resizing.

The check uses the limits of every model the request names. The reported target is therefore the largest size, at the map's own aspect ratio, that all of those models accept. Since the kiosk needs positions that line up with its map, rescaling to that target is the fitting choice.